Some answers in a model eval have no single correct wording. The top risk in a project report, for example, can be stated in two different sentences that are both right. For such answers, Claude Academy's Introduction to Evals course turns to a second model that checks each one, known as an LLM judge. This grader offers speed, flexibility and scale, but it should be trusted only after a person has hand-graded a sample.